**Q: I've been wiring up a Windows client with Zoom's Video SDK, and my understanding is that I should leave audio off when joining and turn it on once I'm in. Have I got that right?**

Yes, that matches the session join pattern in the partner-built Zoom plugin for Claude. Before joining, the pattern sets two fields on the session context, the `ZoomVideoSDKSessionContext` passed to `joinSession`: audio connection is turned off and mute is turned on.

```cpp
context.audioOption.connect = false;  // Connect in onSessionJoin
context.audioOption.mute = true;
```

Audio is then connected from the delegate's `onSessionJoin()` callback, using the audio helper obtained from the SDK object `g_sdk`:

```cpp
void onSessionJoin() override {
    g_sdk->getAudioHelper()->startAudio();
}
```